A housing clinic professor keeps the local court rules in Downloads and the clinic handbook in Dropbox, but she starts setup from inside a project folder. Will Claude be able to open those documents?

Possibly not. The legal-clinic plugin, in Anthropic's claude-for-legal GitHub repository, has a `cold-start-interview` skill for one-time clinic setup, and it tells Claude to check the install scope before the orientation. When the working directory sits inside a project and isn't the user's home directory, Claude warns once that the plugin may be project-scoped and so able to read only files in that directory.

Claude then asks her to confirm a choice before going on. She can keep project scope and move her files into that folder, or pause and reinstall user-scoped, as QUICKSTART.md describes. Had she started from her home directory, the check would be skipped silently.